`chatSessionRetentionDays`, `coworkSessionRetentionDays`, and `codeSessionRetentionDays` are the three retention period settings for sessions in Claude Desktop on third-party clouds. Anthropic's November 3, 2026 changelog tells admins to set all three to 3,650 days as the first step in keeping the idle sessions held by Suspend session deletion (`sessionRetentionHold`), which stops working on December 17, 2026. The change belongs in the configuration that sets them and also in each per-group policy that sets any of them.